An advisor has a call with a married couple in twenty minutes and wants a quick read on whether the relationship is healthy. Later in the week, before a harder planning conversation, she will want a deeper understanding of what drives them.

One skill covers both needs. The `client-behavioral-profile` skill, part of the Zocks Advisor Intelligence plugin in the Claude marketplace, reads one advisory client or household in two ways. The first is a fast temperature check, which says whether the client is cooling, steady or warming. The second is a full behavioral profile that covers, among other things, what motivates them. The temperature check suits the minutes before her call, and the full profile suits the longer preparation.

Both readings draw on Zocks' structured meeting intelligence. The skill requires the Zocks MCP connection, Claude's link to Zocks, and will not run on transcript uploads or other connectors.